**Q: We call several Claude models from different services. How can I confirm each one is still supported?**

Open the Model deprecations page at https://platform.claude.com/docs/en/about-claude/model-deprecations. It gives the lifecycle status of every Claude model, together with the retirement commitment that applies to it, so a single visit covers your whole list.

Status and retirement are two separate pieces of information, so note both. Claude Sonnet 5.5 (`claude-sonnet-5-5`) shows why: its status is Active (legacy), meaning it is still available although Claude Sonnet 5.6 is the current Sonnet model, and its retirement commitment is not sooner than September 28, 2027. Look up your other models on the deprecations page the same way.